An author whose Claude directory connector includes an MCP App may find that the app's embedded websites and entry points are unavailable even though the tools work. The listing's label can explain this. Anthropic approves submitted servers as Community connectors by default, and a Community listing does not include those two MCP App features. For a directory connector, they require a Verified listing, and escalation to Verified review is assessed automatically.